Volunteers at a national food bank network find Claude too talkative, so the developer tries to quiet it for the whole Slack workspace with a single call. The call returns `400`, and the workspace's record shows nothing in that field.

How Claude takes part in a conversation is the `reply_mode` setting of the Claude Tag API, currently a beta for Claude Enterprise organizations only. Only a channel stores it. A workspace's JSON always holds `null` for `reply_mode`, a workspace refuses every non-`null` value with `400`, and sending it `null` changes nothing.

The fix is a loop that calls Update Slack Channel for each channel:

```json
{"settings": {"reply_mode": {"type": "mention_only"}}}
```

With `mention_only`, Claude replies when a person @-mentions it, and it can still reply unmentioned in a thread it's already part of. Some channels can't store any reply mode and will also answer `400`.